**Q: One of our machines runs an older Claude Code build. Started offline, it says `Remote Control is disabled by your organization's policy`, so I assume the admin blocked that user. Right?**

Check the version before concluding that. Before Claude Code v2.1.281, that same message also appeared when Claude Code couldn't fetch the organization's policy and had no saved copy on the machine, for example after starting offline. On those builds, the text can reflect a failed fetch instead of an actual block on Remote Control, the feature that connects claude.ai/code or the Claude mobile app to a local session.

From v2.1.281 on, the failed-fetch state has its own message, "Couldn't verify your organization's policy for remote control". For that state, restoring the network connection is the first step.